**Q: I heard Anthropic has a healthcare repo with something for writing trial protocols. Does it come with a template, and does the template cover who gets left out of a study?**

Yes to both. The clinical-trial-protocol skill, a Claude Code skill in Anthropic's anthropics/healthcare GitHub repository, includes the NIH-FDA clinical trial protocol template as `assets/FDA-Clinical-Protocol-Template.md`. The template is a suggested format for Phase 2 and 3 trials conducted under an Investigational New Drug (IND) or Investigational Device Exemption (IDE) application. Under "5 Study Population" you will find, among others, 5.2 Exclusion Criteria, 5.3 Lifestyle Considerations and 5.4 Screen Failures. The skill's README warns that the protocols it generates are preliminary and do not constitute official FDA or IRB determination or approval.